**Q: Why do people stick `as const` after the schema in `jsonSchemaOutputFormat(...)`? Looks like noise to me.**

It is what gives you a typed result. In the Anthropic TypeScript SDK, `jsonSchemaOutputFormat()` passes a plain JSON schema to `client.messages.parse()` for Claude structured outputs. When that schema is declared with `as const`, TypeScript infers the type of `response.parsed_output` from it. For a schema with required string fields `name`, `email` and `plan_interest` and a required boolean `demo_requested`, the inferred type is:

```typescript
{ name: string; email: string; plan_interest: string; demo_requested: boolean } | null
```

Notice the `| null`, which your code has to account for before reading fields. With an imported or generated schema, `parsed_output` is typed as `unknown` instead.